**The only two tools that a self-hosted Managed Agents server forces**

Running a `web_search` call or a `web_fetch` call is the sole situation in which a self-hosted Claude Managed Agents server sends a request that forces the model to call a single tool. If a model doesn't accept that kind of request, the operator can say so in the model's entry under `models.settings`, the catalog changes keyed by model ID. The field is `forced_tool_choice_supported`, and a value of `false` keeps the server from ever forcing a tool there.